Some operations allow a single safe route, like a narrow bridge with a drop on either side. A database migration that has to run in exact sequence is one. For such work a Skill author supplies guardrails and an exact command, and tells Claude not to alter it or append flags:

```bash
python scripts/migrate.py --verify --backup
```

Fragile steps, a critical need for consistency, or a mandatory order each point to this approach of fixed scripts with few or no parameters. Agent Skill authoring calls it low freedom.